**Worked example: thin research results during a PIA**

A user of the privacy-legal plugin, from Anthropic's claude-for-legal repository, asks for a Privacy Impact Assessment (PIA):

```
/privacy-legal:pia-generation "Location sharing feature"
```

Suppose the configured legal research tool returns almost nothing on one regime's risk-assessment triggers. The pia-generation skill's "No silent supplement" rule, which also covers lawful-basis rules, tells Claude to report the result and stop. Filling the gap from the web or from model knowledge without asking is ruled out, because accepting lower-confidence sources is a lawyer's decision. The prescribed message is:

> "The search returned [N] results from [tool]. Coverage appears thin for [regime / question]. Options: (1) broaden the search query, (2) try a different research tool, (3) search the web — results will be tagged `[web search — verify]` and should be checked against a primary source before relying, or (4) flag as unverified and stop. Which would you like?"

If the user picks option 3, the resulting citations carry `[web search — verify]` in the PIA. Every other citation gets a tag too. Those from a legal research connector are marked `[Westlaw]`, `[regulator site]` or the MCP tool name. Those recalled from training data are marked `[model knowledge — verify]`, and those the user supplied are marked `[user provided]`. The skill says `verify` citations carry higher fabrication risk and should be checked first, and that tags are never stripped or collapsed.

Later, if a regime that regulates disclosures applies, such as CCPA/CPRA or another US state privacy law, Claude checks whether any data flow looks like a "sale," "share" or other regulated disclosure under current statutory definitions. The skill calls third-party advertising "a recurring trap" and has Claude research whether it falls in the regulated category for that regime.